**Test cases for a Python pushed authorization request**

A Linked billing approval (Claude Platform OAuth, beta) starts when your back end sends a pushed authorization request to `auth.claude.com`. This code is plain HTTP, because no SDK covers that host. A typical Python version calls `httpx2.post("https://auth.claude.com/v1/oauth/par", json={...}, timeout=10)`, using the `httpx2` package that comes with the Anthropic SDK. Your own tests have to catch mistakes in the body. In the checks below, `body` is the JSON that your function sent and `code_verifier` is the secret that it generated.

**1. The request is marked as Linked billing.**

```python
assert body["connection_type"] == "organization_shared"
assert body["connection_auth_target"] == "platform"
```

**2. The approval's details are present.** Look for `client_id`, `client_assertion`, `user_profile_id`, `scope`, `redirect_uri`, `state` and `code_challenge`. The redirect URI must be the one registered for the app.

**3. The challenge matches the verifier.** The PKCE code verifier is a random secret that proves your back end started the approval. The body holds a challenge computed from it:

```python
digest = hashlib.sha256(code_verifier.encode()).digest()
expected = base64.urlsafe_b64encode(digest).rstrip(b"=").decode()
assert body["code_challenge"] == expected
assert body["code_challenge_method"] == "S256"
```

This check fails if the code uses standard base64 output that differs from the URL-safe form, or leaves the `=` padding in place.

**4. The secrets are saved.** After the call, the verifier and `state` should both be in back-end storage, tied to the browser session and the customer's record.

**5. Failures stop the flow.** When `response.is_success` is false, the function should raise an error.

**6. Success builds the approval URL.** The function should read `response.json()["request_uri"]`, put it in `query` with the client ID, and return `f"https://auth.claude.com/oauth/authorize?{urlencode(query)}"`.